**Q: Is there Python code that tells me in advance what dimensions Claude will resize my image to?**

This function returns the size before Claude's padding to multiples of 28:

```python
import math

def resized_size(width, height, max_edge, max_tokens):
    def fits(w, h):
        return (math.ceil(w / 28) * 28 <= max_edge and math.ceil(h / 28) * 28 <= max_edge
                and math.ceil(w / 28) * math.ceil(h / 28) <= max_tokens)
    if fits(width, height):
        return width, height
    if height > width:
        h, w = resized_size(height, width, max_edge, max_tokens)
        return w, h
    aspect = width / height
    lo, hi = 1, width  # lo always fits; hi never fits
    while lo + 1 < hi:
        mid = (lo + hi) // 2
        if fits(mid, max(round(mid / aspect), 1)):
            lo = mid
        else:
            hi = mid
    return lo, max(round(lo / aspect), 1)
```

An image that already fits comes back unchanged. Portrait images are swapped to landscape, solved and swapped back. Otherwise a binary search finds the largest width that fits at the same aspect ratio. Pass `max_edge=2576, max_tokens=4784` for Claude 4.7 and later models, and 1568 for both arguments with all other models.